**The `"pending"` MCP server status (Claude Agent SDK)**

`"pending"` is one of the statuses that an MCP (Model Context Protocol) server can report in the `init` system message sent at the start of a Claude Agent SDK query. It does not mean that the server failed; for example, the server may simply not have connected yet. Updated statuses are available later in the session: call the query's `mcpServerStatus()` method in the TypeScript SDK, or `ClaudeSDKClient.get_mcp_status()` in the Python SDK.